# How to fetch every version of an agent, page by page

The List Agent Versions endpoint (`GET /v1/agents/{agent_id}/versions`, part of the Managed Agents beta of the Claude API) delivers its results in pages. These steps collect the whole list for one agent.

1. **Choose a page size.** The optional `limit` query parameter, an int32 number, caps the results on each page. Leaving it out gives 20 per page, and the highest permitted value is 100.

2. **Request the first page without a cursor.**

```bash
curl "https://api.anthropic.com/v1/agents/$AGENT_ID/versions?limit=100" \
    -H 'anthropic-version: 2026-10-21' \
    -H 'anthropic-beta: managed-agents-2026-04-01' \
    -H "Authorization: Bearer $ANTHROPIC_API_KEY"
```

3. **Keep the versions.** They arrive in `data`, an array of `BetaManagedAgentsAgent` objects.

4. **Look at `next_page`.** This field is an optional string or null. A string is a cursor, a token that points to the following page. Null tells you that no results remain.

5. **Send the cursor back.** Put the value of `next_page` into the optional `page` query parameter, which is a string, and repeat from step 3. Below, `NEXT_PAGE` holds the cursor from the previous response, and curl URL-encodes it into the query string:

```bash
curl -G "https://api.anthropic.com/v1/agents/$AGENT_ID/versions" \
    -d "limit=100" \
    --data-urlencode "page=$NEXT_PAGE" \
    -H 'anthropic-version: 2026-10-21' \
    -H 'anthropic-beta: managed-agents-2026-04-01' \
    -H "Authorization: Bearer $ANTHROPIC_API_KEY"
```

The cursor is opaque. Despite the parameter's name, `page` takes that cursor and not a page number such as 2, so pass along what the server returned and do not parse it or build one yourself.